The LIMITED DATA note appears in the practice profile of Anthropic's law-student plugin, from the claude-for-legal repository, when setup collected fewer than 10 materials. It warns that "Downstream skills will operate but outputs will be thinner" and gives three reasons. The outline builder doesn't yet have the student's format, the exam forecast has thin signal on the student's professors, and the grader for IRAC essays won't know the student's writing patterns.